# Decision guide: which failure is behind a Claude Tag `injection failed` error?

When a request through Claude Tag's federated agent access returns HTTP 502 with a reason starting `injection failed ("<connection name>")`, several different problems are possible. The name can be missing. These questions separate the cases.

**Does the reason say that no identity token was issued, or that the connection isn't available in this channel?** Check that the connection applies to the channel, and look at whether the channel has guests or is shared. Make the same checks when a connection fails only in a new channel and your rule doesn't list exact subjects, the token values that identify agents. If the connection applies and Claude keeps receiving a 401 or 403, find out whether its requests arrive with no token.

**Is it an AWS role, with a successful `AssumeRoleWithWebIdentity` event in CloudTrail?** Then sign-in isn't the issue. Agent Proxy, which signs requests with the role's credentials, couldn't sign this one, and it never left for AWS. Unless the reason says that the sign-in was refused, an absent event can mean the same thing, because Claude may be reusing credentials from an earlier sign-in. Expect a pattern: one kind of request always fails, such as every call to one host, while others may work. The rest of the reason points to one of four causes:

* a hostname with no usable region
* a public AWS page
* a large request to a service other than S3 with no content hash
* an S3 upload with signed chunks

**Is it a Google Cloud identity failing in a new channel, with no log entry showing the agent's subject?** Google doesn't record these entries by default. Turn on Data Access audit logs for the Security Token Service API and for the API being called, and have Claude resend the request.